**Q: For a test I need expected cache writes and reads on request one versus request two. Claude API, four breakpoints.**

Assume `cache_control` markers (cache breakpoints) on tools, instructions, RAG documents and the final user message of a Messages API request.

**First request:** `cache_creation_input_tokens` covers all cached segments, namely tools, instructions, RAG documents and conversation history. `cache_read_input_tokens` is 0, since there are no cache hits yet.

**Later request, within the cache lifetime:** if it only adds a user message and you move the fourth breakpoint onto that message, `cache_creation_input_tokens` covers just the new user message and the previous assistant turn. `cache_read_input_tokens` covers all previously cached tokens: tools, instructions, RAG documents and the previous conversation.

In both cases `input_tokens` is near 0, because it counts the tokens after the final breakpoint.